For someone handling templates across several clients, Claude can move from one client workspace to another, sort templates into folders and share those templates with teammates. When OG (Open Graph) images or embeds are needed, Claude can mint signed dynamic URLs for them. All four abilities belong to the Orshot connector, which links Claude to Orshot, an API that generates images, PDFs and videos from templates.